**I assumed OpenTelemetry spans for Claude always contain the prompt and the reply, but mine have neither. Why?**

Prompts and replies are content attributes, and the Anthropic SDK and the Claude API put those only on spans with Full content. With Full content, the `anthropic.messages.create` span for a Messages request has four:

- `gen_ai.system_instructions`: the request's `system` prompt.
- `gen_ai.input.messages`: the request's `messages`.
- `gen_ai.output.messages`: the response's `content`, as one `assistant` message.
- `gen_ai.request.stop_sequences`: the request's `stop_sequences`, as a string array.

The first three are JSON strings following the OpenTelemetry `SystemInstructions`, `InputMessages`, and `OutputMessages` schemas, respectively. Oversized content is shortened to fit the content limits, with `anthropic.content.truncated` set to `true`. On streamed requests, `gen_ai.output.messages` has extra conditions and can be missing.